A tool defined with the `tool()` helper function in the Claude Agent SDK for TypeScript can carry Model Context Protocol (MCP) tool hints: readOnlyHint, destructiveHint, openWorldHint and idempotentHint. Supplying them is optional. The helper gained this ability in version 0.2.27, and the hints are specified through what the SDK calls `annotations`.